Revenue in an initiation report is broken out in three tables: 20-30 rows by product, 15-20 rows by geography and 10-15 rows by channel. Alongside them sit the three full statements, namely a balance sheet of 35-45 rows, a cash flow statement of 30-40 rows, and an income statement of 40-50 rows spanning five historical and five projected years. The initiating-coverage skill's quality checklist, in the equity-research plugin of Anthropic's anthropics/financial-services repository, requires all six.